After a Claude API request is compared with the previous one to explain a prompt cache miss, Python SDK code must handle three outcomes: no divergence found, comparison unfinished, or a reason available. Below, `r2` is a response to a request that sent an earlier response's `id` in `diagnostics.previous_message_id`.

```python
diagnostics = r2.diagnostics
if diagnostics is None:
    outcome = "no divergence"
elif diagnostics.cache_miss_reason is None:
    outcome = "pending"
else:
    outcome = diagnostics.cache_miss_reason.type
```

All three branches read the response's `diagnostics` field, which is the output of cache diagnostics.